When Claude Code requests time out over a slow network or behind a proxy, the 10-minute window for response headers may be too short. Every API request attempt gets 600000 milliseconds by default to receive them, and that window can grow as far as 2147483647 milliseconds. It is not a cap on a streaming response's duration once headers have come back. The environment variable that widens it is `API_TIMEOUT_MS`.

```json
{
  "env": {
    "API_TIMEOUT_MS": "1200000"
  }
}
```